**Q: I passed the bundle ID first when I created a Claude Tag bundle credential with the Anthropic TypeScript SDK, so I assume retrieving, updating and deleting it start with the bundle ID too. Correct?**

No. On the beta resource `client.beta.organization.claudeTag.bundles.credentials`, only `create` and `list` take `bundleID` first. `retrieve`, `update` and `delete` take `credentialID` as their first positional argument, followed by the request parameters (`params` here).

```ts
const { credentials } = client.beta.organization.claudeTag.bundles;

await credentials.retrieve(credentialID, { ...params });
await credentials.update(credentialID, { ...params });
await credentials.delete(credentialID, { ...params });
```

They send GET, POST and DELETE respectively to /v1/organizations/claude_tag/bundles/{bundle_id}/credentials/{credential_id}. `retrieve` and `update` return `BetaClaudeTagBundleCredential`, while `delete` returns `BetaClaudeTagDeletedBundleCredential`.